Searching an LLM gateway's log for an exact URL can miss Claude Code's traffic, because Claude Code appends a query string like `?beta=true`. Match on the `/v1/messages` path instead. The entry that confirms a working setup is a `POST` to that path with status `200`, together with a reply printed in the terminal. An administrator produces that entry by running a single one-shot prompt in a shell configured with the gateway's address and a key: `claude -p "Reply with one word: connected"`.